Aisha sat in on a vendor call for an office move. Reading the notes that Claude posted under the transcript, she sees the floor plan task assigned to her when Jonah had volunteered for it. She wasn't the one who set Claude up in the channel, and she assumes she must edit the ticket and the notes separately.

Claude Tag accepts corrections from anyone in the thread. Aisha writes an ordinary reply under the notes, such as "Jonah owns the floor plan task, not me." Claude then updates both places: the ticket in the tracker and the page where it published the notes. A wrong date can be fixed with the same kind of reply in the thread.